# Worked example: reading a federation issuer object

In the beta Claude API, each OIDC issuer that an organization trusts for workload identity federation is described by a `BetaFederationIssuer` object. Here is an excerpt of one, with illustrative values.

```json
{
  "name": "github-actions",
  "check_jti": true,
  "jwks_polling_disabled_at": "2024-11-05T08:00:00Z",
  "poll_status": null,
  "created_at": "2024-10-30T23:58:27.427722Z",
  "updated_at": "2024-10-30T23:58:27.427722Z",
  "updated_by_actor_id": null,
  "archived_at": null,
  "archived_by_actor_id": null
}
```

`check_jti` is true, its default, so the jwt-bearer exchange enforces single use for tokens that include a `jti` claim. Tokens lacking `jti` get through without that replay protection.

`jwks_polling_disabled_at` is set, which shows that repeated fetch failures led Anthropic's JWKS poller to pause for this issuer. After repairing the upstream JWKS endpoint, where the signing keys are published, POST `jwks_polling_disabled: false` to the issuer update endpoint. If the issuer backs a rule whose scope is anything other than `workspace:developer` or `workspace:inference`, you may need a Console session to do so.

`poll_status` reports the live polling state. It is filled in when you retrieve one issuer and when you list issuers, archived ones included. A null value is typical in three cases: the issuer uses inline keys and is never polled, polling has not begun, or the status is temporarily unavailable.

The remaining fields form a history. `created_at`, `updated_at` and `archived_at` give the times. The matching `created_by_actor_id`, `updated_by_actor_id` and `archived_by_actor_id` fields give the tagged ID of whoever acted, prefixed `user_` or `svac_`. Any of the three actor fields can be null, as two are in this excerpt.